**Get Plugin Usage in the Claude API: reference briefing**

Get Plugin Usage is an endpoint in the Claude API's organization analytics API. An endpoint is a combination of an HTTP method and a path that a client calls to get a particular result. For Get Plugin Usage, the method is `GET` and the path is `/v1/organizations/analytics/plugins`:

```
GET /v1/organizations/analytics/plugins
```

Anthropic's documentation describes the endpoint in one sentence: "Get per-plugin install + invocation usage for a given day, with pagination." That description has four parts.

- **Breakdown:** Usage is reported per plugin, so the figures are separated by plugin.
- **Kinds of usage:** The endpoint covers both installs and invocations of a plugin.
- **Time period:** The usage returned is for a given day.
- **Delivery:** Results are paginated, which means that a result set can be delivered in successive pages instead of all at once.

The endpoint is documented on the Claude Platform page titled "Plugins," at `https://platform.claude.com/docs/en/api/organization/analytics/plugins`.